Letting a patch-writing fixer or a reviewer fall back to the session default model is a deviation that must be logged during Step 4 of the Claude Code Migration Kit. Each role has an assigned model: the `[fixer model]` placeholder names the one for fixers and `[reviewer model]` names the one for reviewers, both as set out in the migration's Model plan. Anthropic's kit states this rule in its survey build prompt, `prompts/05-survey-build.md`.